Halfway through a long debugging afternoon, Wei ran `/clear` in Claude Code and then realized the link to his investigation timeline had been somewhere in the earlier output. Scrolling back through the terminal turned up nothing.

The timeline is a Claude Code artifact, a live page hosted on claude.ai and available on Pro, Max, Ultra, Team, and Enterprise plans, and finding it doesn't depend on terminal history. Claude Code reads the list shown by the `/artifacts` command from Wei's claude.ai account. The command therefore still works after `/clear`, and it works in a brand-new session tomorrow. He runs `/artifacts`, selects the timeline, and presses `c` to copy its link.

If Wei is in a browser instead of the terminal, his gallery at claude.ai/code/artifacts lists the artifacts he has created.